**Our pitch-deck generator on Claude Opus 4.8 keeps giving us off-white slides with serif headlines, and we never asked for that. Is something misconfigured?**

Nothing is broken. You are seeing the house style that Claude Opus 4.8 uses by default, and it appears in slide decks as well as web UIs. Its ingredients are consistent: a warm cream or off-white background near `#F4F1EA`, serif display type such as Georgia, Fraunces or Playfair, italic word-accents, and an accent color in the terracotta/amber range.

Whether that is a problem depends on the brief. The style reads well for editorial, hospitality and portfolio work. It is a poor fit for dashboards, dev tools, fintech, healthcare and enterprise apps, so a deck for one of those products needs explicit design direction in the prompt.